Most people are best served at first by letting Claude look at the work in progress and choose for itself which connected services, or connectors, to load. That dynamic selection is what happens by default in Claude, Cowork, Claude Desktop, and Claude Mobile. The mode responsible is called Auto, one of three options under Tool access alongside Always available and On demand.